**`client.beta.organization.external_storage.activate` (Python SDK)**

This Admin API method has Anthropic check an Amazon S3 bucket setup for Enterprise Frontier Safeguards (EFS, in beta). It takes the ID of the External Storage, Anthropic's record of your bucket, and sends no body. The checks run while the request is in progress, and `storage.status.type` holds the resulting status.

```python
client = anthropic.Anthropic()

storage = client.beta.organization.external_storage.activate(
    "estrg_01SDCCSbTxrXDpWc1phhtcfK"
)

print(f"status: {storage.status.type}")
```

A refused AWS account ID, bucket name, or region produces a 400 error that has no `error.details.error_code`. Follow the instructions in its `message`.